Akil — New York City, a Claude plugin for NYC public records, comes with advice in its marketplace listing on how to treat results. Before drawing conclusions, users should check four things: source references, reporting periods, coverage, and result limits. The listing also warns, "No results does not prove that no records exist."